**Our platform team mounts Vault's Kubernetes auth at `k8s-prod`, and the pod's service account token sits at a custom path. Can self-hosted Claude Managed Agents cope with that?**

Both locations are configurable under `secret_store.type: hashicorp_vault`. `secret_store.kubernetes.mount_path` says where Vault mounts the Kubernetes login method and defaults to `kubernetes`. `secret_store.kubernetes.service_account_token_file` is the path of the token that the server presents at each login, and its default is `/var/run/secrets/kubernetes.io/serviceaccount/token`.

```yaml
secret_store:
  kubernetes:
    role: agents-server
    mount_path: k8s-prod
    service_account_token_file: /var/run/vault/token
```

The one required field of this method is `secret_store.kubernetes.role`, the Vault role that the server logs in as. Bind that role to the server's service account. Leave `token_file` and `approle` unset, because exactly one login method is allowed.